**Two layers for one tool entry in the Java and Go SDKs**

Declaring the wait tool for Claude's async tools takes an inner value and an outer wrapper in Java and Go. The inner value holds the longest single wait that your application will allow while a slow tool call runs, and the wrapper makes it an entry for `tools`. Java writes the 600 seconds as a long:

```java
ToolUnion.ofWaitTool20261101(WaitTool20261101.builder().maxWaitSeconds(600L).build())
```

Go writes them with `anthropic.Int`:

```go
{OfWaitTool20261101: &anthropic.WaitTool20261101Param{MaxWaitSeconds: anthropic.Int(600)}}
```

The wrapper is the tool union variant, named `ToolUnion.ofWaitTool20261101` in Java and `OfWaitTool20261101` in Go.